**Worked example: interpreting a deployment budget in Terraform**

Suppose that the `anthropic_beta_deployments` data source of the Anthropic Terraform provider returns a Claude Managed Agents deployment whose `budget` attribute has this shape:

```hcl
budget = {
  limit = {
    max_list_cost = {
      amount   = "2500"
      currency = "USD"
    }
  }
}
```

**The amount.** `budget.limit.max_list_cost.amount` is counted in minor units of the currency, which for USD are cents. The value "2500" therefore means $25.00, and "50" would mean fifty cents. It is written as an integer decimal string with no leading zeros. A string is used in place of a number so that float rounding is never applied.

**The currency.** `currency` is an uppercase ISO-4217 code. `USD` is the only one currently supported. The accepted set is closed, and it grows only when a new currency is priced.

**What the ceiling applies to.** The budget is a spend ceiling stamped onto each session created from the deployment. Here every such session may accrue at most $25.00 in list cost, which is what `max_list_cost` expresses.

**Which price is counted.** The limit is measured at list price, regardless of any negotiated discount. As a result, the cap fires at or before the actual charge reaches the same figure.

**When there is no ceiling.** A deployment with no budget set has no `budget` value at all, so there is no `amount` to read for that entry.